# Three levels of detail in a failed Claude API call (Rust)

When a request fails, the Claude API Rust SDK (in beta) handles retries on its own. Application code deals with the errors that the call returns, and it can inspect them at three levels. The text of the error message is not one of them: print it if useful, but never branch on it.

**Level one: the variant.** The error is a `CallError`. `CallError::Api` wraps an API error, while `CallError::Timeout` is a distinct variant for a request that timed out. An arm written for `Api` therefore never sees a timeout.

**Level two: the kind.** Inside `CallError::Api`, `kind()` yields an `ApiErrorKind`. A match guard comparing it with `ApiErrorKind::RateLimit` selects rate limits.

**Level three: the code.** To single out one exact failure, compare `error_code()` with a value of `anthropic::error::ErrorCode`, wrapped in `Some(&...)`. `EnforcedSpendLimitReached` marks an enforced spend limit that has been hit.

All three levels appear here, with the narrowest test first:

```rust
use anthropic::error::ErrorCode;
use anthropic::{ApiErrorKind, CallError};

match client.messages().create(params).await {
    Ok(message) => println!("{}", message.text()),
    Err(CallError::Api(error))
        if error.error_code() == Some(&ErrorCode::EnforcedSpendLimitReached) =>
    {
        eprintln!("Spend limit reached: {error}");
    }
    Err(CallError::Api(error)) if error.kind() == ApiErrorKind::RateLimit => {
        eprintln!("Rate limited: {error}");
    }
    Err(CallError::Timeout(error)) => eprintln!("Timed out: {error}"),
    Err(error) => return Err(error.into()),
}
```

`client` is an `anthropic::Client`, and `params` is a `MessageCreateParams`. Both `ApiErrorKind` and `CallError` are imported from the crate root. The closing arm converts anything unhandled with `into()` and returns it to the calling function.